**`url_sources.server_tool_results`**

`server_tool_results` belongs to the `web_fetch` tool's configuration in the Anthropic Terraform provider's `anthropic_beta_agents` data source. This read-only attribute says which of two tools, `web_search` and `web_fetch`, have results that contribute URLs that may be fetched. Its location in the schema is:

```
items.tools.agent_toolset_20260401.configs.web_fetch.url_sources.server_tool_results
```

A null value means it was not set, and in that case both tools' results are allowed.